Canva, Notion and Sentry, among other providers, were publishing a skill alongside their Model Context Protocol (MCP) server in Claude as of April 22, 2026, listing the skill next to their connector in Anthropic's web directory. Anthropic reported on that date that the practice was increasingly common. The pairing gives an agent the raw capabilities from the server and, from the skill, an opinionated playbook for using those capabilities well.